Anthropic's Pricing and Cost Optimization pages hold the per-model cost figures for Claude, and those figures change with each model release. Savings on the Claude API should be sized from the current versions of these two pages. If a measured figure quoted in the claude-api skill's cost guide differs from what a freshly fetched page shows, the page takes precedence.